**Code review: a diff that drifted from its plan**

A team follows Claude Academy's AI-native SDLC playbook. The author planned a change in Claude Code plan mode, where Claude drafts a plan without editing files, and committed the approved plan as `plan.md`.

**Reviewer:** The plan reads well. It has the same four sections as the playbook's example: "Files that change", "Order of work", "Risks" and "Proof". Each step cites the numbered requirements from `spec.md`, such as R1 and R4, and the risk points to a concern that the spec flagged, so I could check plan against spec line by line. One commit, however, touches a file that "Files that change" does not list.

**Author:** The implementation departed from the plan there. I explained it in a ticket comment.

**Reviewer:** That is the habit plan mode replaces. In the traditional workflow, the approach stays in someone's head or a ticket comment, and reviewers first meet it in the finished diff, when rework is slow. A written plan lets us correct the approach before code is written. When implementation departs from the plan, `plan.md` should be updated in the same commit.

**Author:** I will amend it. Can we stop this from recurring?

**Reviewer:** The playbook suggests considering a hook that enforces synchronization between plan and implementation. It also affects measurement. The lagging indicators for this play are rework cycles per change and how often the merged diff still matches the committed `plan.md`.